Automated triggers, not direct chat, accounted for 90% of turns with Claude agents three weeks into one product launch. A trigger could be a Slack message, a scheduled run or a Notion page. The figure comes from Eric Liu, a product manager at Notion, describing the company's External Agents feature. In the top workspaces, by his account, three or four agents handled dozens of threads a day in multiplayer workflows, and automations were the main driver there too.